**Skip all approvals in Cowork: which setting governs it**

Skip all approvals, a Cowork mode in Claude Desktop, was changed in v4.29.0 (2026-10-27) to follow the organization's Cowork setting instead of its Claude Code settings. A device's own Claude Code managed settings still apply. When an admin turns Skip all approvals or Auto off, tasks in that mode drop lower at their next start or message. The change did not apply to third-party deployments.